Mei is estimating a sprint for a desktop app that connects to third-party Model Context Protocol (MCP) servers. Her developer says sign-in discovery needs two code paths instead of one, and she asks why the extra work lands on the app.

MCP proposal SEP-985 (created 2025-07-16) named this tradeoff when it introduced a fallback to the well-known URL `/.well-known/oauth-protected-resource`. Server developers gain: they avoid complex header injection, and integration in distributed environments is simpler. Client developers pay: when a 401 response has no `WWW-Authenticate` header pointing to the protected resource metadata (the document naming the authorization server), the client must run its own metadata discovery logic, which increases its complexity.

The proposal accepted that cost because it reduces friction for server deployments and may encourage broader adoption. Mei budgets for both paths, checked against the current MCP specification, since SEP-985 is a Final, historical record.